**Review of a Claude Tag rollout plan at a healthcare organization**

A team submitted this plan for Claude Tag, the Claude app for Slack, intending to keep protected health information (PHI) out of Claude's reach.

```
1. Give Claude Tag Admin to every team lead
2. Turn Claude on in the approved channels
3. Ask compliance to review after launch
```

**Missing prerequisite.** The plan never names a subscription. Restricting Claude to approved channels takes an Enterprise plan, which has the setting that turns Claude on or off per channel, in addition to Claude Tag's general prerequisites.

**Line 1 is too broad.** Apart from Owners of the Claude organization, only Claude Tag admins can change **Respond in all channels** or an **Enable Claude Tag** switch. The **Claude Tag Admin** permission should go only to people trusted to approve a channel as PHI-free.

**Line 2 is one step of five.** An Owner should turn Claude off everywhere by default, reset workspaces and channels that carry their own setting, turn Claude on only in channels approved as PHI-free, turn off direct messages, and block channel names that signal PHI. Everything is at `claude.ai/admin-settings/claude-tag`, and the workspace and channel settings are under **Claude's access** on the **Channels** tab.

**Tools are absent.** Approved channels and disabled direct messages are two of three safeguards. The third is connecting only tools that are PHI-free.

**Line 3 is in the wrong place.** Legal and compliance teams should review the setup before Claude is turned on. Anthropic's guidance on this configuration is not legal advice.